**`exceeds_baseline`, `matches_profile` and the failing `review`**

`exceeds_baseline` says that an automatic control's current value is stricter than the recommended value, and `matches_profile` says that the two are equal. The Claude Compliance API rates both of these Security posture statuses `passed`. `review` covers the looser direction: despite its mild name, it has the rating `failed`, and the Security posture page shows the control as Failed. `review` also has no connection to `review_due`, which is an attestation `state` meaning that the end date has come.